**Async tool calls and `status` in the Claude API**

The `status` field belongs to async tool calls. Placed on a `tool_result` block (the reply to one of Claude's `tool_use` requests), it allows an application to respond to a slow custom tool's call while the tool is still working. The tool's actual result is then delivered in a later `tool_result` block. The field is optional. Using it takes more than adding the field, since async tool calls place further requirements on the request and on the application's tool loop.